A freelancer's research agent piles up old tool results and reasoning over many turns, and he has written his own function to cut entries out of the message list. Context editing, a beta feature of the Claude API, covers this with edits declared in the request. The Claude Cookbook notebook "Cost Optimization on the Claude API" (August 9, 2026) enables it in the Python SDK through the beta client:

```python
r = client.beta.messages.create(
    model=SONNET,
    max_tokens=4096,
    tools=TOOLS,
    messages=messages,
    betas=["context-management-2025-06-27"],
    context_management={"edits": [
        {"type": "clear_thinking_20251015"},
        {"type": "clear_tool_uses_20250919"},
    ]},
)
```

`SONNET` holds the notebook's Sonnet model name and `TOOLS` its tool definitions. Defaults matter: tool clearing triggers at 100K tokens, and thinking clearing keeps all prior thinking by default on that Sonnet model. In the notebook's short loop, neither edit changed a request.